The `query` and `body` request options of the Anthropic TypeScript SDK send extra values on calls that would otherwise silently drop them. Those calls are `DELETE` requests and methods with no query or body parameters of their own. Request options are passed as the last argument of the method. A separate option, `headers`, adds headers. In this example, `id` is a message batch's ID and `baz` is an undocumented parameter:

```typescript
client.messages.batches.retrieve(id, {}, { query: { baz: "value" } });
```